Task difficulty and length affect which Claude model to pick as well as which settings to use. A harder or longer agentic task on Claude Sonnet 5.5 calls for `high` effort, the level above `medium` in the control over how much the model thinks. When a job ranks among the hardest long-horizon work, the decision shifts to the model itself, and an Opus model serves better than Claude Sonnet 5.5.